`anthropic.AsyncAnthropic(auth_token=environment_key)` builds the Python client for a webhook-driven worker in a Claude Managed Agents self-hosted sandbox. The `auth_token` argument carries the environment key, a credential generated in the Console on the environment's page. The worker code reads that key from `ANTHROPIC_ENVIRONMENT_KEY` and reads the environment's ID from `ANTHROPIC_ENVIRONMENT_ID`.

```python
import os
import anthropic

environment_key = os.environ["ANTHROPIC_ENVIRONMENT_KEY"]
environment_id = os.environ["ANTHROPIC_ENVIRONMENT_ID"]
client = anthropic.AsyncAnthropic(
    auth_token=environment_key,
)
```